**Q: I just removed a host from my Managed Agents environment. Are the sessions that are already running cut off from it now?**

Don't count on it. In Claude Managed Agents (beta), a session that was running when you tightened its cloud environment can keep the old limits until it ends. Removing an entry from `allowed_hosts`, the environment's list of reachable hosts, may therefore leave that host reachable to those sessions.

Two steps finish the change: start new sessions, and stop the ones that were already running. Do the same after any tightening of the environment, such as moving from `unrestricted` to `limited` networking or turning `allow_package_managers` off.